Dmitri maintains the order system for a bicycle parts seller. He has heard that Claude can "cancel orders" and asks where that action would really happen, since access to the production database is weeks away.

With client-side tools on the Claude API, Claude only requests a call. The developer's own code carries it out. The Claude Cookbook's customer service agent recipe (April 3, 2024) shows this with ordinary Python functions that hold hard-coded synthetic data:

```python
def get_customer_info(customer_id):
    # Simulated customer data
    customers = {
        "C1": {"name": "John Doe", "email": "john@example.com", "phone": "123-456-7890"},
        "C2": {"name": "Jane Smith", "email": "jane@example.com", "phone": "987-654-3210"},
    }
    return customers.get(customer_id, "Customer not found")
```

Dmitri can build and test the chatbot against such stand-ins today. In a real deployment, the same functions would interact with the actual customer database and order management system.